**Study note: two 12-hour limits in Claude in Amazon Bedrock**

The figure of 12 hours appears twice in authentication for Claude in Amazon Bedrock (the Messages API on `bedrock-mantle`), and it describes two different credentials.

**An IAM assumed role session** has a 12-hour maximum. An administrator creates a role whose trust policy names a SAML, OIDC or AWS Identity Center provider and whose permissions policy allows `bedrock-mantle:CreateInference` on specific model ARNs only. A developer authenticates with the corporate provider, assumes the role and receives temporary credentials from AWS STS. Those credentials are used to *sign* requests.

**A short-term bearer token** also tops out at 12 hours, with a second cutoff: it ends earlier if the AWS session that generated it ends first. A token generated from a session with three hours left is good for three hours. It comes from the Amazon Bedrock console or from one of AWS's token generator libraries, and it works in the generating AWS region and nowhere else.

The practical difference is the signature. A bearer token is sent *instead of* one, so a direct HTTP request that carries a token leaves out signing elements such as cURL's `--aws-sigv4` and `-u` options and the `x-amz-security-token` header.

**A long-term bearer token** has no 12-hour ceiling. It can be generated in the Amazon Bedrock console, it runs until its expiration date, and one created without a date never expires. AWS recommends long-term tokens only for exploration.